**An annotated evaluation suite for a spreadsheet Agent Skill on Claude Platform**

Suppose an author has written `formatting-sales-reports`, an Agent Skill whose `SKILL.md` tells Claude how to format sales report spreadsheets. Enterprise approval calls for 3–5 representative queries per Skill, spanning should-trigger cases, should-not-trigger cases, and ambiguous edge cases. The author submits these four:

| Query | Category |
| --- | --- |
| "Format this quarter's sales report." | Should trigger |
| "Apply our report layout to this sales spreadsheet." | Should trigger |
| "What do you think the trend in my spreadsheet means?" | Should not trigger |
| "Can you clean up these numbers?" | Ambiguous |

The third query carries much of the weight for triggering accuracy, which measures whether a Skill activates for the right queries and stays inactive for unrelated ones. It catches a Skill that fires at every mention of a spreadsheet, even when the user only wants to talk about the data.

The suite then runs in two configurations. The first loads the Skill alone and reveals its isolation behavior, meaning whether it works correctly by itself. An instruction that refers to a template file absent from the directory would surface here. The second loads it beside the existing Skills, which is coexistence testing. Before production approval, the reviewer verifies triggering accuracy and output quality and confirms that nothing in the active Skill set has regressed.

Finally, testing is repeated across the models the organization uses. If it runs Haiku, Sonnet, and Opus, all three are tested, since a result on one model does not establish the Skill's effectiveness on another.